# How to plan automated configuration for Claude Platform

Use these steps to decide which tool manages which resource.

**1. Install the Terraform provider.** The provider, launched in beta on December 3, 2026, lets you manage Claude Platform resources as code. Get it from the Terraform Registry with this source address:

```
anthropics/anthropic
```

**2. Sort your resources into the provider's two groups.** Organization resources include workspaces, service accounts, Workload Identity Federation issuers and federation rules. Claude Managed Agents resources include agents, environments, vaults and skills.

**3. Match the list to your platform.** On Claude Platform on AWS, and on Claude Models on Google Cloud (Anthropic managed), the provider can manage many of these resources, so confirm each type you need. On Claude Managed Agents on Amazon Bedrock, it manages agents, memory stores and memories.

**4. Account for AWS's role on Amazon Bedrock.** Claude Managed Agents has been in beta on Amazon Bedrock since December 1, 2026. AWS operates that service and sends the bill for usage. Access is governed by AWS IAM, so involve whoever owns your IAM setup. Claude Platform on AWS and Amazon Bedrock are listed separately in step 3, with different provider coverage, so write down which one each workload uses.

**5. Script Claude Tag Access bundles with the Claude Tag API.** A Claude Enterprise organization can use beta endpoints of this API to read and replace the GitHub repositories and the plugins in an Access bundle. They use this beta header value:

```
experimental-claude-tag-2026-10-21
```

Since the write operation replaces, a careful script reads the current repositories or plugins first and compares them with the intended set.